**Q: I assume Warp had to build some special approval system for the changes its improver agent makes to other agents. Is that right?**

No. In Warp's self-improving agent setup, an agent's instructions live in a skill, which is a plain file, and the improver agent that refines those instructions produces an update that is entirely a skill file change. It therefore moves through the normal code-review workflow as a PR. In Warp's issue triage example, where the improver taught the triage skill when to apply the "ready to spec" label, the PR arrived with a description that explained two things: which feedback signals prompted the change, and what the change altered.